**Listing Claude Code sessions from a script**

A script that needs a machine-readable list of Claude Code sessions can get one as a JSON array. For the active sessions, the command is `claude agents --json`. Completed background sessions are not part of that list unless you ask for them, which is what the extra `--all` flag does:

```bash
claude agents --json --all
```